A help desk technician, Ravi, gets a ticket with a single line: Claude Code says `Google Cloud authentication failed`. The developer who filed it uses Claude Models on Google Cloud (Anthropic managed), the Claude API run by Anthropic and reached through a Google Cloud project. Ravi needs an order in which to rule things out.

Credentials come first, handled the same way as for `Google Cloud credentials expired or invalid`. A Google account user runs `gcloud auth application-default login` again, and a service account key file is replaced with a new key.

If the error survives, four checks remain:

* **Project**: the `GCP project` line in `/status` names the right project.
* **Workspace**: the `Workspace ID` line in `/status` shows the right ID.
* **IAM role**: the account has `roles/claude.user` or `roles/claude.admin` on that project.
* **Service**: `claude.googleapis.com` is enabled on that project.